Switching models is on the roadmap for a fantasy-sports companion app. Its agent reads each player's league data through stored logins, and the lead developer hopes that some model offers a generally available way to hold those logins. She also wonders whether moving from `claude-haiku-4-5-20251001` to `claude-sonnet-5-6` would lose the feature.

The feature in question is vaults in Claude Managed Agents. A vault holds one end user's third-party credentials, which are registered once and referenced by ID at session creation. Vaults are in beta on every model. They belong to the Managed Agents API, whose status is beta for all models, and both of the models she is comparing are supported.

Model choice therefore does not change the status. With either model, vaults remain beta and requests need the beta header `managed-agents-2026-04-01`.